Each Monday Yusuf inherits the pager from a colleague who is usually too tired to write up the week. He wants a report ready when the shift turns over.

The `oncall-handoff` skill of Anthropic's claude-tag-oncall plugin runs at rotation change in the monitoring channel, the team's standing alerts channel, and it works from an incident channel too. Normally it is a scheduled routine, so the report is waiting at turnover, but it also runs on a manual ask. Claude builds the summary and posts it directly as the report. The outgoing oncall corrects it in place, and Claude walks the incoming oncall through the open items and notes when they take over.

Yusuf can try "run the oncall handoff" once by hand, then schedule it with "run the handoff every Monday 09:00".